**`Invalid plugin installation URL` error in the Claude Code VS Code extension**

`Invalid plugin installation URL` is an error that an `install-plugin` link for the Claude Code VS Code extension can fail with. When it appears, check the `marketplace` query parameter. It must hold the marketplace's source, meaning a GitHub `owner/repo`, an `https://` URL, or a git SSH address, because the marketplace's name isn't accepted. A link with a source value looks like this:

```text
vscode://anthropic.claude-code/install-plugin?plugin=code-review&marketplace=anthropics/claude-plugins-official
```